**`/bg` and `←` keep the permission mode**

`/bg` and the `←` key send the Claude Code session you are working in to the background, where it keeps running without a terminal attached and appears in agent view (research preview). Claude Code keeps the permission mode the session was in at that moment. If you had switched it to `acceptEdits` or `auto`, it stays in that mode after you detach.

```text
/bg
```